# Reference: The Nine Tools of Ketryx MCP

Ketryx appears in the Claude marketplace on claude.com, where it can be added to Claude and is summarized as a way to "Search and explore regulated software lifecycle data." Its listing says that Ketryx MCP, the name it uses for the offering, opens a user's unified compliance data directly to their AI tools, so that a compliance question receives an instant and auditable answer drawn across the whole toolchain.

Under the heading "Tools," the listing gives nine identifiers. The table below sorts them by the word that begins each name.

| First word | Count | Tool names |
|---|---|---|
| `get` | 4 | `get_kql_filter_context`, `get_item_records`, `get_items_change_history`, `get_project_settings` |
| `find` | 2 | `find_projects`, `find_versions` |
| `list` | 1 | `list_configuration_items` |
| `resolve` | 1 | `resolve_references` |
| `hybrid` | 1 | `hybrid_search_items` |

Some of the names differ in small ways that are easy to miss when writing them out. The tool `get_item_records` uses the singular "item," while `get_items_change_history` uses the plural "items," as do `list_configuration_items` and `hybrid_search_items`. In the same way, `find_projects` is plural and `get_project_settings` uses the singular "project." All nine Ketryx tool names are lowercase, with underscores between the words, and `hybrid_search_items` is the only one that contains the word "search."